Claude Security is a product available on the Enterprise plan, and it is separate from the Claude Security plugin for Claude Code despite the shared name. The product is the one to look at in two situations: you want a managed service that monitors your repositories, or you want scans to run on Claude Mythos. The plugin, by contrast, runs a vulnerability scan that you start in a Claude Code session, from your shell, or in GitHub Actions.